**If I build the digest in Anthropic's Cowork webinar, will I learn to make it run by itself each week? I'd also like to know which features my company has turned on.**

Both are covered in Anthropic's "Building your first workflow with Cowork" webinar, under a topic called "Making it stick". The digest in question is a personal weekly digest, built live with Cowork during the session, that gathers a user's priorities, calendar and updates for the week. The webinar shows how to turn that digest into a scheduled task so that it runs automatically every week. The same topic also shows where to find what is enabled for the user's organization.